**Questions about Linked billing's beta status and model coverage**

*What does the feature do at request time?* Linked billing charges Claude API requests to a customer's Claude organization once that customer has approved your OAuth app. Your back end still sends each request under your own identity, the operator service account. The request carries the ID of the customer's user profile, your record for that customer, and Anthropic reads that ID to know whom to bill.

*Does every call need a beta header?* No. The header value is `user-profiles-billing-2026-10-01`, and it is required only on requests that send `billing_policy`.

*What does "beta" commit me to?* Linked billing is in beta on the Claude API and rests on Claude Platform OAuth, a Beta Service. That means prerelease software, provided under your agreement with Anthropic (the Commercial Terms of Service, for example) and the Service Specific Terms.

*Can the interface move under me?* Yes. Endpoints, parameters and behavior can all change during the beta, and the service might not be suitable for production use.

*Which models can I use?* These twenty:

- Fable: `claude-fable-5-2`, `claude-fable-5-1`, `claude-fable-5`
- Mythos: `claude-mythos-5-2`, `claude-mythos-5-1`, `claude-mythos-5`, `claude-mythos-preview`
- Opus: `claude-opus-5-6`, `claude-opus-5-5`, `claude-opus-5`, `claude-opus-4-8`, `claude-opus-4-7`, `claude-opus-4-6`, `claude-opus-4-5-20251101`
- Sonnet: `claude-sonnet-5-6`, `claude-sonnet-5-5`, `claude-sonnet-5`, `claude-sonnet-4-6`
- Haiku: `claude-haiku-5-5`, `claude-haiku-4-5-20251001`